`anthropic-java-vertex` 3.0.0 goes with version 3.0.0 of `com.anthropic:anthropic-java`, the first release of Anthropic's Java SDK to use Claude API version `2026-10-21`. The same match applies to `anthropic-java-bedrock`, `anthropic-java-aws`, `anthropic-java-foundry`, `anthropic-java-google-cloud` and `anthropic-java-mcp`. A project that depends on any of the six moves it to 3.0.0 in the upgrade that raises the core artifact. Calls on Amazon Bedrock to models numbered 4.6 or lower are the exception and stay on the SDK version in use today.